Engineers can't yet send anything to Claude from a staff organization that an admin just made in the Verification Portal. What it lacks is funding: either its own credits or a contract has to be in place first. The requirement applies to an internal organization created in the portal, which is how a platform company can bring its employees' use of Claude under the Enterprise Frontier Safeguards (EFS) beta.